An IT administrator at a logistics firm has spent months setting up company rules for Claude Code: a managed CLAUDE.md, a list of approved MCP servers, some deny rules. Now developers are installing their own plugins, and she wonders whether one of them could quietly undo that work.

The sec-default mod addresses this. A mod is a Claude Code plugin whose behaviour lives in a hooks module, and sec-default is the security default for organizations; its source is in the `mods` folder of the anthropics/claude-code GitHub repository. Seated outermost in the hook chain, it keeps her classic hooks, managed CLAUDE.md and rules, settings, MCP allowlist, deny rules and permission prompts away from user-tier plugins, the ones a person installs. It also keeps a person's mod from carrying out the model's call before the permission check allowed it. Everything else passes through untouched.